**Worked example: matching an advisor's needs to Zocks tool names**

Zocks links Claude to the client data that financial advisors rely on: conversation intelligence, meeting insights, and the goals, concerns and planning opportunities captured across every client interaction. Its Claude marketplace listing names its tools without describing their inputs or outputs, so this exercise matches needs to tools by name alone.

Suppose an advisor who has added Zocks to Claude wants to review one client's goals and concerns.

**Need 1: find the client.** The two contact tools are the candidates.

```
contacts_search_contacts
contacts_get_contact_details
```

Going by the wording, `contacts_search_contacts` fits the job of searching among contacts, and `contacts_get_contact_details` fits the job of getting the details of a contact.

**Need 2: look at AI results.** Three Zocks tools share the `ai_results` prefix.

```
ai_results_list_results
ai_results_get_ai_result
ai_results_get_agent_result
```

The name `ai_results_list_results` suits an advisor who wants a list of results. The other two names both use the verb get. One, `ai_results_get_ai_result`, refers to an AI result, and the other, `ai_results_get_agent_result`, refers to an agent result.

**Check the spelling.** In `ai_results_get_ai_result` and `ai_results_get_agent_result`, the prefix is plural and the final word is singular. In `ai_results_list_results`, both are plural. The contact tools show a similar switch, with plural "contacts" ending the search tool and singular "contact" inside the details tool.